A retired teacher has her health information scattered around: diagnoses on paper, readings on a wrist device, and lab results lost somewhere in her email. She wants to know which of it an assistant could actually use.

Juno, an AI health assistant for chronic illness whose agents run on Claude, works from the health data each person chooses to share. She can upload her medical history, records, diagnoses and medications directly into Juno. The app pulls in data from connected devices and wearables where available. A Gmail connection, newly available when the Claude customer case study on Juno was written, lets users import test results and referral letters buried in their inboxes. One route was not ready: direct integrations with health systems' electronic records were still in development at the time of the case study.